After installing a system `ripgrep` package, you have a choice about where to tell Claude Code to stop using its bundled binary. One option is the `env` block of `settings.json`, where the value is written as the string `"0"`:

```json
{ "env": { "USE_BUILTIN_RIPGREP": "0" } }
```

The other option is to define the same variable in your shell environment. In both cases the name is `USE_BUILTIN_RIPGREP` and the value is `0`.